The Digits plugin for Claude lists four tools on its page in the Claude plugin marketplace. They are `list_businesses`, `select_business`, `list_business_users` and `query_transactions`. Three of the four names refer to businesses, and the remaining one refers to transactions. Digits itself is a plugin for tracking and analyzing finances, which turns a user's Digits financials into a live data feed for Claude.